**Sending a message and handling dispatch in the Research Desk workshop**

In Anthropic's Research Desk workshop (anthropics/cwc-workshops), a participant chats with a head of research agent, which staffs the desk by dispatching one filing analyst per ticker. Two parts left for the participant to write are the `user.message` send and the dispatch handler. Both share one file, which is where the `TODO(workshop-N)` stubs numbered 1 and 7 are completed in the workshop's solutions folder:

```
src/lib/orchestrator.ts
```